An operations analyst talks about "our approval workflow" and "the CI workflow" all day while using Claude Code. In older versions, simply typing the word set off Claude Code's workflow keyword, so she started writing "process" instead.

She can use the word normally again. Claude Code 2.1.178 (June 15, 2026) changed the workflow prompt keyword to trigger only on explicit phrases, such as "run a workflow" or "workflow:", and no longer on any mention of the word. The same release gave the keyword a purple shimmer highlight.

On 2.1.178 or later, a sentence like "explain why the CI workflow failed" is an ordinary mention. When she does want the keyword to fire, she writes an explicit phrase like "run a workflow" or begins with "workflow:".